The 64 KB browser limit affects what a custom OpenTelemetry collector receives when a Claude for M365 task pane (Excel, PowerPoint, Word, or Outlook) closes before a turn ends. Browsers cap the requests sent as the pane closes at 64 KB in total. Any span or log record that does not fit is not sent. Raising the add-in's attribute size cap makes it possible for a single prompt to pass the limit by itself.